# Field names by SDK language for reports by project and project tag

Claude Enterprise organizations with access to project tags can group Usage and Cost Analytics API reports by claude.ai project and by project tag, a key and value label such as `cost_code` and `CC-4410`. The feature is in beta. When you port reporting code to Java, PHP, C# or Go, several names change spelling.

| Name in the API | Java | PHP | C# and Go |
| --- | --- | --- | --- |
| `claude_project_id` | `claudeProjectId` | `claudeProjectID` | `ClaudeProjectID` |
| `project_id` | `projectId` | `projectID` | `ProjectID` |
| `project_name` | `projectName` | `projectName` | `ProjectName` |
| `time_bucket_width` | `timeBucketWidth` | `timeBucketWidth` | `TimeBucketWidth` |

The first three names serve the name lookup. A cost row carries `claude_project_id`. A response from Get Chat Project Usage or Get Project Usage, two Claude Enterprise Analytics API endpoints, carries `project_id` and `project_name`. Pairing the two IDs gives the row its name, although both endpoints can return a project that has none.

The fourth name controls time buckets. Giving it the value `1d` splits the report into separate rows per day.

C# and Go also capitalize three row fields:

- **`Cost`** is their spelling of `cost`, the field on rows of a cost report.
- **`Usage`** is their spelling of `usage`. Sending the cost request's parameters to the usage endpoint returns token usage, and those rows have this field where cost rows have `cost`.
- **`Amount`** is their spelling of `amount`, which you sum to verify a cost report. Drop both the project and tag group-by values and resend the request to get one row for the entire range. The amounts across every page of the grouped report should equal that row's total, give or take rounding in the last few decimal places.